One step back from Claude Opus 5.6 on the Claude API is Claude Opus 5.5, with the ID `claude-opus-5-5`. One step back from Claude Sonnet 5.6 is Claude Sonnet 5.5, with the ID `claude-sonnet-5-5`. The Haiku family is numbered differently. Claude Haiku 5.5 is the newer Haiku model, and the model before it is Claude Haiku 4.5, which a request names as `claude-haiku-4-5-20251001`.